Halfway through wiring Claude into a warehouse barcode app, a developer cannot recall the exact class name for a tool in the Anthropic C# SDK. He starts writing a small reflection program to dump the assembly's members, then sits waiting for `dotnet run` to finish.

A text search of the installed DLL is quicker and is enough to locate class and property names:

```bash
strings ~/.nuget/packages/anthropic/*/lib/*/Anthropic.dll | grep -i websearch
```

Any search term can replace `websearch`. The next step is to write `Program.cs` with the names found and compile. If a member name is wrong, the compiler reports `error CS1061: 'X' does not contain a definition for 'Y'` within a few seconds. A reflection probe loses on speed because its first compile is slow enough to be backgrounded in many environments, which leaves the developer polling for a result.